**Reference Sheet: The 14 Tools in the Semrush Plugin for Claude**

The Semrush plugin can be added to Claude from the Claude marketplace (claude.com/marketplace/plugins/semrush). It deals with SEO (search engine optimization), PPC (pay-per-click advertising), keyword research, backlink analysis, domain analysis, competitor analysis, and traffic and market analytics. Its listing names 14 tools, which are sorted below by the pattern of their names.

Two tool names refer to reports:
- `execute_report`
- `get_report_schema`

Seven names end in `_research`:
- `audience_research`
- `backlinks_research`
- `competitors_research`
- `keyword_research`
- `organic_research`
- `paid_search_research`
- `shopping_research`

Two names end in `_overview`:
- `domain_overview`
- `traffic_overview`

The remaining three follow no shared pattern:
- `position_tracking`
- `projects`
- `site_audit`

Alongside the tools, the listing states what users can do with the plugin. They can target the right keywords, audit domains, track competitor performance, close backlink gaps and fix technical issues. A backlink is a link that points to a site from another site. Two further uses concern change over time: users can track paid search moves and catch market shifts early.

Several of these stated uses share vocabulary with the tool names. Keywords appear in `keyword_research`, competitors in `competitors_research`, backlinks in `backlinks_research` and paid search in `paid_search_research`.